# How to make a first List Plugins request with curl

List Plugins (`GET /v1/organizations/plugins`) is the Claude API endpoint that returns an organization's Plugins. It belongs to the Plugins API, which only Claude Enterprise organizations can use; Claude Platform (Claude Console) organizations and organizations with HIPAA readiness enabled do not have it.

**1. Pick a credential.** Two kinds of key work:

- an Admin API key that has either the `read:plugins` scope or the `read:org_audit` scope
- a Compliance Access Key that has the `read:compliance_org_data` scope, which the endpoint accepts only while the Compliance API is enabled

**2. Send the request.** The key travels as a Bearer token in the `Authorization` header:

```bash
curl https://api.anthropic.com/v1/organizations/plugins \
    -H 'anthropic-version: 2026-10-21' \
    -H "Authorization: Bearer $ANTHROPIC_API_KEY"
```

**3. Check the headers.** The call above carries no beta header, and it needs none. You may send `anthropic-beta: ce-plugins-2026-09-01`, since the endpoint accepts it, but it is optional. When you leave it out, `anthropic-version` becomes mandatory, which is why the example includes that header.

**4. Set the page size.** With no `limit` query parameter, the page size is 20. Any value from 1 through 100 is allowed. This request asks for the largest page:

```bash
curl 'https://api.anthropic.com/v1/organizations/plugins?limit=100' \
    -H 'anthropic-version: 2026-10-21' \
    -H "Authorization: Bearer $ANTHROPIC_API_KEY"
```